Moving to a new computer with a Claude Desktop zip export is a copy, not a sync. For Claude for Government users whose organization allows the move, exporting the zip file and importing it elsewhere leaves your data on the old computer. Keep that old computer until you have finished the move.